**Cache misses every time I tweak my system prompt. The edit is tiny. Why?**

The size of the edit doesn't matter, but its position does. Prompt caching in the Claude Messages API hashes the request prefix in one fixed sequence: `tools`, then `system`, then `messages`. That puts the top-level `system` field close to the start, ahead of every conversation turn. Any change there, even a single appended sentence, yields a different hash, so the request misses the cache for the system prompt and for all cached messages that follow it. On models that support mid-conversation system messages, such as `claude-opus-5-6`, leave the field alone and append a `{"role": "system"}` message to `messages` at the point where the new instruction should start applying.